`Connectors.List` and `Plugins.List` are two organization analytics methods in the Anthropic Go SDK, both found under `client.Organization.Analytics`. `Connectors.List` takes `anthropic.OrganizationAnalyticsConnectorListParams`, calls GET `/v1/organizations/analytics/connectors`, and returns pages of `anthropic.AnalyticsConnectorActivity`. `Plugins.List` takes `anthropic.OrganizationAnalyticsPluginListParams`, calls GET `/v1/organizations/analytics/plugins`, and returns pages of `anthropic.AnalyticsPluginActivity`. In each case the page is a `*pagination.PageCursor`.

```go
client.Organization.Analytics.Connectors.List(ctx context.Context, query anthropic.OrganizationAnalyticsConnectorListParams) (*pagination.PageCursor[anthropic.AnalyticsConnectorActivity], error)

client.Organization.Analytics.Plugins.List(ctx context.Context, query anthropic.OrganizationAnalyticsPluginListParams) (*pagination.PageCursor[anthropic.AnalyticsPluginActivity], error)
```